`client.beta.agents.create()` in the TypeScript SDK creates a Claude Managed Agents agent, the versioned object that sessions later reference. Its argument sets the `name`, `model`, `system` prompt and `tools` on the agent object:

```ts
const agent = await client.beta.agents.create({
  name: "Coding Assistant",
  model: "claude-opus-5-6",
  system: "You are a helpful coding agent.",
  tools: [
    {
      type: "agent_toolset_20260401",
      default_config: { permission_policy: { type: "auto" } },
    },
  ],
});
```

The method sits in the beta namespace, and the returned `agent.id` is the value a session uses to refer to this configuration.